Everyone on a research lab's weekly call speaks English, but the captions in their in-house Windows client come out in some other language. A postdoc who knows C++ volunteers to fix it.

The Zoom plugin's guide to live transcription with the Zoom Video SDK for Windows, in anthropics/knowledge-work-plugins, attributes wrong-language transcription to the spoken language not being set correctly. Its fix loops over the available languages, finds the one whose ID matches the desired code, and sets it as the spoken language:

```cpp
auto languages = manager->GetAvailableLanguages();
for (auto lang : languages) {
    if (wcscmp(lang->getLTTLanguageID(), L"en") == 0) {
        manager->SetSpokenLanguage(lang);
        break;
    }
}
```

In this code `manager` is the example's `TranscriptionManager`, and `en` is the code for English. `SetSpokenLanguage` takes the language object itself rather than the code string.